**Glossary: spending terms in Claude Managed Agents**

Claude Managed Agents is in beta, uses the beta header `managed-agents-2026-04-01`, and is offered on the Claude API, Claude Platform on AWS and Claude Models on Google Cloud (Anthropic managed). These terms describe how it limits what a session spends.

**Session.** A stateful resource whose transcript persists until you delete it. Managed Agents is not eligible for ZDR, with one exception: self-hosted Managed Agents under Legacy ZDR.

**Session budget.** An optional hard ceiling on spend, supplied in the `budget` field at session creation. When the session's list cost reaches the ceiling, the platform stops issuing new model requests. A request that is already in flight still completes, so the final total can end a fraction above the budget.

**List cost.** The running total of everything a session has consumed, priced continuously at public list rates. It has three parts: model tokens at the list price of each model that served them, web searches at $10 USD per 1,000, and session running time at $0.08 USD per hour. The budget is compared against this total.

**`list_cost`.** The reported form of list cost, found on the session and its events. It is a whole number of cents, rounded to the nearest cent. Enforcement uses the exact unrounded amount, so the reported figure can sit up to half a cent above or below the value that the platform checks.

**`budget_reached`.** The `stop_reason` of a session that has paused at its cap. The session is idle and has not been terminated, and it keeps its history and its sandbox as any other idle session does.